**What do I loop over to show text from `client.messages.stream()`?**

*New to the Anthropic Python SDK. I found `client.messages.stream()`, but I don't want to dig through event objects. I only care about the words Claude writes.*

Iterate `stream.text_stream`. Open the stream in a `with` block, because it works as a context manager, and each pass of the loop hands you the next piece of text:

```python
client = anthropic.Anthropic()

with client.messages.stream(
    max_tokens=1024,
    messages=[{"role": "user", "content": "Hello"}],
    model="claude-opus-5-6",
) as stream:
    for text in stream.text_stream:
        print(text, end="", flush=True)
```

The two `print` arguments matter for display. `end=""` stops Python from adding a newline after every piece, and `flush=True` pushes each piece to the terminal immediately.